Tag edits on a Claude Code session and tag edits on a Claude Code routine (a scheduled task) are reported the same way by `GET /v1/compliance/activities` in the Compliance API: as tagged IDs of the affected tag keys, split by outcome. On both `ccr_session_tags_updated` and `ccr_routine_tags_updated`, keys that lost their value are listed in `removed_claude_project_tag_key_ids`, while keys given a new or different value are listed in `set_claude_project_tag_key_ids`. Each array is optional.